To match an exact phrase in a company wiki, Anthropic's enterprise-search plugin runs a keyword search and puts escaped quotation marks around the words:

```
query: "\"API migration timeline\""
```

Without the inner quotation marks, `query: "API migration"` is an ordinary keyword search for exact terms. A conceptual question goes to semantic search through a different field:

```
descriptive_query: "API migration timeline and decision rationale"
```

The plugin's search-strategy skill gives these forms as its query translation for `~~knowledge base`, the placeholder name for the connected wiki.